The Tomorrow.io Weather MCP App, a plugin that shows interactive weather, air quality, pollen and wildfire-risk widgets in Claude, exposes nine tools. Its Claude marketplace listing names them as follows:

```
tio_mcp_apps_list_widgets
tio_mcp_apps_show_aqi_6
tio_mcp_apps_show_aqi_mini
tio_mcp_apps_show_aqi_pollen
tio_mcp_apps_show_aqi_pollutant
tio_mcp_apps_show_current_6
tio_mcp_apps_show_fire
tio_mcp_apps_show_summary
tio_mcp_apps_show_upcoming
```

Every name begins with the prefix `tio_mcp_apps_`. One continues with `list_widgets`, and the other eight continue with `show_`.